A kayak-tour booking bot has Claude check conditions through a weather function before recommending a launch time. The developer wants replies to flow live, yet her single loop treats each item as one event and finds no text in it.

With tools, streaming in the Claude API TypeScript SDK goes through the tool runner, `client.beta.messages.toolRunner` in the SDK's beta namespace, with `stream: true`. It is read at two levels: the outer loop yields one stream per runner iteration (message), and the inner loop yields that iteration's events.

```typescript
const runner = client.beta.messages.toolRunner({
  model: "claude-opus-5-6",
  max_tokens: 64000,
  tools: [getWeather], // defined with betaZodTool
  messages: [{ role: "user", content: "Can we paddle tomorrow?" }],
  stream: true,
});

for await (const messageStream of runner) {
  for await (const event of messageStream) {
    if (
      event.type === "content_block_delta" &&
      event.delta.type === "text_delta"
    ) {
      process.stdout.write(event.delta.text);
    }
  }
}
```

Once consumed, a runner cannot be iterated again.